`helm template` is the review step that comes before installing the Claude Enterprise MCP tunnel chart. Run from the directory that holds `values.yaml`, it renders the chart into a file named `rendered.yaml`, which you then read. Replace `<chart-version>` and `<chart-digest>` with the chart version and digest that you verified.

```bash
helm template mcp-tunnel \
  oci://us-docker.pkg.dev/anthropic-public-registry/charts/tunnel:<chart-version>@<chart-digest> \
  -n mcp-tunnel \
  -f values.yaml > rendered.yaml
```